**Telling automatic from manual caching while reviewing Claude code**

A reviewer reading Python code for the Claude API sees `{"type": "ephemeral"}` and wants to know which kind of prompt caching is in use. The value alone doesn't answer that, because both kinds share it. Location decides. If it sits beside `model` and `max_tokens` as an argument to `client.messages.create`, the code uses automatic caching, the recommended method. If it sits inside an individual content block next to `type` and `text`, the code uses manual caching. In each case the name attached to the value is `cache_control`.

```python
system = [{"type": "text", "text": "You are an expert on this large document...",
           "cache_control": {"type": "ephemeral"}}]  # manual placement
```